`/color` is a Claude Code slash command that sets a color for the prompt bar in the current session. Version 2.1.75 added it for all users.

```
/color
```

That release made a second change to the prompt bar: when a session is named with the `/rename` command, Claude Code displays the session name on the bar.